Every few months, Denise, the IT administrator at a logistics company on a Claude Enterprise plan, sends a reminder asking staff to tidy up their old material in Claude. She would prefer a setting to a recurring email.

Claude Enterprise plans have custom data retention controls, and these can be configured. Data retention here means how long data is kept. The instructions are in the Anthropic Privacy Center at privacy.claude.com, in the article "Configure custom data retention controls for Enterprise plans". It sits in the Commercial Customers collection, which serves users of the API, the Console, and the Team and Enterprise plans.

The plan matters. Although the collection as a whole also covers Team plans, this article names Enterprise plans specifically. Denise's company is on Enterprise, so she can follow it to see what the controls offer and set them up.